Turning on C++/CLI for a Zoom SDK wrapper project on Windows comes down to one line of project configuration:

```xml
<CLRSupport>true</CLRSupport>
```

It sits in a `PropertyGroup` next to `<ConfigurationType>DynamicLibrary</ConfigurationType>` and `<CharacterSet>Unicode</CharacterSet>`. The Zoom plugin in Anthropic's knowledge-work-plugins repository, in its "SDK Wrappers and GUI Integration" guide, puts these settings in the wrapper's `.vcxproj` file.